**Screenshots due before the identity team replies**

Yuki is drafting a proposal for a translation-review workflow and wants to click through the browser interface of self-hosted Claude Managed Agents first. Her request for an application in the company's identity provider is sitting in a queue, and she only needs the interface on her own workstation.

She doesn't have to wait. The release includes a mock sign-in provider, which is the way to try the server's console on one machine instead of doing the administrator's sign-in setup. On that machine, plain HTTP sign-in works only at `localhost` or `127.0.0.1`.

The full setup is a separate, one-time job for an administrator: single sign-on with the terminal login, a TLS-terminating proxy in front of port 8400, and the console's address added to the identity provider application.